A robotics lab's research engineer, Anneke, provisions Linux workstations with scripts. She has seen Mac profiles and Windows registry instructions for Claude and wants to know where her script should put organization-wide settings, and where a researcher's own settings end up.

Claude Desktop on third-party (3P) reads one managed location and one local location on Linux:

```
Managed: /etc/claude-desktop/managed-settings.json
Local:   ~/.config/Claude-3p/configLibrary/
```

Her script writes the lab's keys to `/etc/claude-desktop/managed-settings.json`, using JSON values. The local path is a directory in the user's home folder, and the in-app configuration window writes to it.

One rule links the two: if the managed file sets any key other than app-behavior keys, the managed configuration takes effect and the app ignores locally written values. After her script changes the file, researchers fully quit and reopen the app, because configuration takes effect at launch.